**Claude Sonnet 5.6, 5.5, and 5: who reads whom within the family**

Claude Sonnet 5.6 can build on thinking blocks, the reasoning your code sends back from earlier turns, that came from Claude Sonnet 5.5 or Claude Sonnet 5. Claude Sonnet 5.5 can build on blocks from Sonnet 5, but not on blocks from Sonnet 5.6. Claude Sonnet 5 reads neither newer model's blocks. An unreadable block is dropped by the API for that request and isn't billed, so the switch itself raises no error over it.